**An ECDSA-only verifier meets unfamiliar checkpoint content**

Picture a verifier for the beta Access Transparency transparency log that implements ECDSA alone. The Compliance API hands it a key of a type it cannot process, so it skips that `log_keys` entry on the basis of its `algorithm` field. A checkpoint then carries a signature line with a key hash it does not hold, or with a name different from its origin (the log's identifying string), and it passes over that line. An unknown extra line following the root hash is disregarded too, although the signature covers it.